**Self-configured cloud providers disappear after a Claude Desktop sign-in restriction**

Tomás, a data engineer, had pointed his Claude app at his team's Amazon Bedrock account by filling in the settings himself. The morning after IT restricted the app to the company's account, his setup no longer took effect.

This is expected behavior. Once `forceLoginOrgUUID` is deployed in the Claude Desktop policy, the app ignores any third-party inference configuration that people set up on their own, starting from the next launch. Third-party inference here means running Claude through another provider instead of directly.

The fix sits with IT. To keep people on Amazon Bedrock, Google Cloud's Agent Platform, Microsoft Foundry or an LLM gateway, administrators deploy a configuration to those computers in the same Claude Desktop policy that carries `forceLoginOrgUUID`. Finding out who relies on such a provider is one of the checks to make before rolling the key out.